A treasurer models how an acquired business will use spare cash to repay three separate loans. In her draft, a junior loan shrinks before a senior one, and by the fifth year one balance has dropped below zero.

The lbo-model skill in the model-builder plugin of Anthropic's financial-services repository covers both errors under debt paydown and cash sweeps. It notes that when an LBO (Leveraged Buyout) has multiple debt tranches, meaning separate layers of borrowing, there is usually a priority order among them. The cash sweep, which applies available cash to paydown, should respect that priority waterfall.

The skill also states that balances cannot go negative, and it says to enforce this by using MAX or MIN functions appropriately. Its verification checklist repeats both points: paydowns must respect cash availability and priority, and ending balances cannot be negative.